**`ConnectionTokens` and the storage helpers**

`ConnectionTokens` is the dataclass in which Anthropic's Python refresh sample for Claude Platform Linked billing (Claude Platform OAuth beta) keeps one customer connection's tokens. Both token fields use `field(repr=False)`. The `on_hold` flag is True when the refresh token might have been used, and `hold_reason` says why. Developers write `load_tokens(connection_id)` and `save_tokens(connection_id, tokens)` themselves for their own secret store. A third helper, `client_assertion()`, reads the app's JWT from the file that `CLIENT_ASSERTION_FILE` names.

```python
from dataclasses import dataclass, field


@dataclass
class ConnectionTokens:
    refresh_token: str = field(repr=False)
    access_token: str = field(repr=False)
    expires_at: int  # Unix seconds
    refresh_expires_at: int  # Unix seconds
    on_hold: bool = False  # True: the refresh token might have been used
    hold_reason: str | None = None  # "lost" or "invalid_grant"
```